**The Code tab shows its usual colors despite a colors mod**

If the Code tab of the Claude Desktop app ignores the colors from a Claude Code mod (a plugin that runs your code), first look at how you sign in. Claude Desktop v5.11492.5 or earlier, used with a third-party provider rather than a Claude account, doesn't take mod colors, so troubleshooting doesn't apply there. In every other setup, ask four questions. Is the version old? Did the mod load? Did the app refuse the theme? Did any mod in the session make another `$.theme` call, such as `$.theme.set` or `$.theme.clear()`?